Are the built-in tools on in general, and is this particular tool on? Claude Managed Agents (beta `managed-agents-2026-04-01`) answers these two questions in two places within the `agent_toolset_20260401` entry of an agent's `tools` array. The toolset-wide answer lives in the `default_config` object. The answer for one named tool, such as `bash`, lives in an item of the `configs` array. Both places use the same field name, `enabled`.

```json
"default_config": { "enabled": true }
```

```json
{ "name": "bash", "enabled": false }
```